**Q: I defined my own tool with `tool()` in the Python Agent SDK and it returns `resource_link` blocks. I assumed they'd show up under `resourceLinks` like they do for other MCP servers, but the key is never there. What did I misconfigure?**

Nothing is misconfigured. A tool defined in-process with `tool()` never produces the `resourceLinks` key in `UserMessage.tool_use_result`. The SDK flattens that tool's `resource_link` blocks to text before the Claude Code CLI sees the result, so the CLI has no link blocks left to list.

The key applies to tools on external MCP servers whose results contain `resource_link` blocks, with Python Agent SDK 0.2.150 or later and Claude Code v2.1.257 or later. Meeting those version requirements doesn't change the outcome for in-process tools.